**Lab exercise: fill in the permission branch (Claude Managed Agents, Go SDK, beta)**

*Background.* During a Managed Agents session, a tool call can stop and wait for the client to allow or deny it. That happens under `always_ask`, or under `auto` if no determination was reached. Either way the streamed event has `EvaluatedPermission` set to the `Ask` constant.

*Task.* Replace the four blanks in this fragment from the body of a `for stream.Next()` loop.

```go
current := stream.Current()
if current.EvaluatedPermission == /* A */ {
    result := /* B */
    if approve(current) {
        result = /* C */
    }
    if _, err := client.Beta.Sessions.Events.Send(ctx, session.ID, anthropic.BetaSessionEventSendParams{
        Events: []anthropic.BetaManagedAgentsEventParamsUnion{{
            OfUserToolConfirmation: &anthropic.BetaManagedAgentsUserToolConfirmationEventParams{
                ToolUseID: /* D */,
                Result:    result,
            },
        }},
    }); err != nil {
        panic(err)
    }
}
```

Then state who supplies `approve` and what it returns when nobody is present.

*Solution.*

- **A** is `anthropic.BetaManagedAgentsAgentEvaluatedPermissionAsk`, which matches both kinds of pause.
- **B** is `anthropic.BetaManagedAgentsUserToolConfirmationEventParamsResultDeny`. Denial is the starting value.
- **C** is `anthropic.BetaManagedAgentsUserToolConfirmationEventParamsResultAllow`, reached only through a passing approval check.
- **D** is `current.ID`. The confirmation names the very event that reported the pause, and it is sent without leaving the loop.

The `approve` function belongs to your application. Its signature is `approve(e anthropic.BetaManagedAgentsStreamSessionEventsUnion) bool`, and its body either puts the question to a person or applies a rule of your own. In an unattended run it returns false, which leaves `result` at deny.

*Common mistake.* Swapping B and C compiles, since both are values for the same `Result` field, but it inverts every decision.